**`screenshot` in the Claude Messages API browser toolset**

`screenshot` is the tool in the Claude Messages API's browser toolset that captures the current browser viewport. Its input type is `BrowserScreenshotInput`. A call to the tool is represented by a `BrowserScreenshotToolUseBlock`, a tool-use block in which the name is `"screenshot"` and the toolset name is `"browser"`, as these fields show:

```
name: "screenshot"
toolset_name: "browser"
input: BrowserScreenshotInput
```